A user who has lost track of what Claude posts on a schedule can ask for a list in the direct message and see everything they set up there. Adjusting one of those items takes a description of what should be different, and ending one takes naming it. This is how standing work, called routines, is managed in a DM with Claude Tag.